# How to fetch an MCP tunnel by ID with curl

These steps use Get Tunnel, an endpoint of the Claude API's Tunnels API. The Tunnels API is in research preview and may change without a deprecation period.

**1. Have the tunnel's ID ready.** Get Tunnel takes a single path parameter, `tunnel_id`. It is a string of the form `tnl_...`. Put it in a shell variable named `TUNNEL_ID`, and put your API key in `ANTHROPIC_API_KEY`.

**2. Send the request.**

```bash
curl https://api.anthropic.com/v1/tunnels/$TUNNEL_ID \
    -H 'anthropic-version: 2026-10-21' \
    -H 'anthropic-beta: mcp-tunnels-2026-06-22' \
    -H "Authorization: Bearer $ANTHROPIC_API_KEY"
```

The ID goes at the end of the URL. The API key travels as a Bearer token in the `Authorization` header. Keep the `anthropic-beta` line exactly as written, because every Tunnels API request needs `mcp-tunnels-2026-06-22`.

**3. Read the result.** An example 200 response looks like this, with placeholder values:

```json
{
  "id": "id",
  "archived_at": "2019-12-27T18:11:19.117Z",
  "created_at": "2019-12-27T18:11:19.117Z",
  "display_name": "display_name",
  "domain": "domain",
  "type": "tunnel"
}
```

Six fields appear in that JSON object. Two of them, `archived_at` and `created_at`, hold timestamps. The `type` field has the value `"tunnel"`. The other three are `id`, `display_name` and `domain`.

To look up a different MCP tunnel, change the value of `TUNNEL_ID` to another `tnl_...` ID and run the same command; each call fetches one tunnel.